**Q: I'm brand new to MCP. When the AI "uses a tool," does the model call the server itself, or what actually happens?**

The client sits in the middle, and the model never messages the server directly in this flow. The Model Context Protocol (MCP) specification, version 2026-07-28, lays out the basic sequence for tools:

1. Discovery: the client sends `tools/list` and the server returns its tools.
2. Selection: the language model (LLM) picks a tool and tells the client.
3. Invocation: the client sends `tools/call` to the server, which returns the tool result.
4. Processing: the client passes that result to the LLM.

For trust, safety and security, there SHOULD always be a human in the loop who can deny a tool invocation.